**Crop or show everything: fitting video in the Zoom Video SDK for Windows**

Filling the whole window can cost part of the picture. In the Zoom Video SDK for Windows Canvas API, where the SDK renders into the application's window, a fill that may trim edges is `ZoomVideoSDKVideoAspect_FullFilled`, and a smart crop that fills the window is `ZoomVideoSDKVideoAspect_PanAndScan`. When nothing should be cut, letterboxing or pillarboxing without cropping comes from `ZoomVideoSDKVideoAspect_Original`, while the full video framed by black bars comes from `ZoomVideoSDKVideoAspect_LetterBox`.